**Q: Does `ant auth login` or a Console key apply when Claude is consumed through a cloud provider?**

Use the cloud provider's credentials in that case. CLI sign-in with `ant auth login`, Workload Identity Federation, App Attest, and Developer API keys are the methods for accounts and organizations in the Claude Console (`platform.claude.com`). On a cloud platform, your code authenticates with that platform's own credentials. This holds for:

- Claude Platform on AWS
- Claude Models on Google Cloud
- Claude in Microsoft Foundry
- Amazon Bedrock, in both forms: Claude in Amazon Bedrock (`bedrock-mantle`) and Claude on Amazon Bedrock (`bedrock-runtime`)